**Long waits are made of short polls**

Waiting a long time for a session to arrive takes many brief requests with the work poller for self-hosted Claude Managed Agents (beta). One poll holds for 999 milliseconds at most, and the helper issues the next by itself. You can shorten the hold to as little as 1 millisecond, or make the check non-blocking with a null value: `None` (Python), `null` (TypeScript) or `param.Null[int64]()` (Go). The option involved defaults to 999 and is called `block_ms`, written `blockMs` in TypeScript and `BlockMs` in Go.